**Q: How long does an incognito chat stick around? I leave Claude Desktop open for weeks.**

Claude Desktop on third-party platforms (3P), 20.10192.0 or later, deletes an incognito chat from the device at any of these points:

- When the app quits or restarts
- When you sign out
- After a crash, the next time you start the app

Leaving the app running doesn't preserve the chat indefinitely. While the app stays open, it deletes an incognito chat that nobody has used for 30 days. If your administrator set `chatSessionRetentionDays`, the number of days in that key replaces the 30. A deleted incognito chat can't be recovered. These chats, which stay out of history and search, are available when an administrator sets `incognitoChatsEnabled` to `true`.